**cloudflared seems connected and happy, yet calls through my MCP tunnel on Claude Platform still fail. Could a certificate be the problem even so?**

It could. After the outbound connection to the tunnel edge, a request still has to pass inner TLS, the TLS session from Anthropic to your proxy. If Anthropic rejects the proxy's certificate at that stage, inner TLS fails, and the evidence is in the proxy's log:

```
tls handshake failed
```

So read the proxy logs next. If the message is there, check the certificate's expiry, whether its Subject Alternative Name matches `*.<tunnel-domain>`, and whether the signing CA is registered with Anthropic for this tunnel. MCP tunnels on Claude Platform are in research preview.